The `aws-external-anthropic` namespace is where IAM actions for Claude Platform on AWS live, and the same string is the service name for SigV4 signing. Two STS actions are part of the setup as well. Amazon Bedrock uses `bedrock-mantle` for its Messages API integration and `bedrock` for `bedrock-runtime`. API key users have a further step when migrating: they need a new Claude Platform on AWS API key and the IAM permissions to use it.